Some Slack posts never reach Claude. That is why a post visible in a Slack channel may have no counterpart in an export from the Compliance API remote session endpoints, which are open only to Claude Enterprise organizations. When every post matters, the record to keep is the organization's own Slack history, because a Claude Tag transcript does not serve as a full Slack record.